Priya runs a small team that builds an agent for reconciling supplier invoices through an API account. Her complaint is simple: the agent stops for a human click on calls that are plainly routine, and she wants it to keep going by itself on the ordinary steps.

Anthropic's changelog entry of September 10, 2026, listed for API accounts, addresses this. It announced that permission policies in Claude Managed Agents now include an automatic option, called the auto permission policy. A permission policy governs whether an agent's tool calls go ahead. With the auto option, Claude Managed Agents can run routine tool calls automatically. The server evaluates each agent or MCP tool call and runs it, denies it, or pauses for approval, so Priya is still asked when the server can't decide.